**`helm upgrade` command for a corrected MCP tunnel domain or ID**

This `helm upgrade` runs the setup component again on a Claude Enterprise MCP tunnel whose server certificate setup issues. It is for installs that don't use Argo CD, and it runs immediately after the stored domain is removed. Fill in the chart version and digest that you recorded, and keep `--set setup.force=true` after `-f values.yaml`.

```bash
helm upgrade mcp-tunnel \
  oci://us-docker.pkg.dev/anthropic-public-registry/charts/tunnel:<chart-version>@<chart-digest> \
  -n mcp-tunnel \
  -f values.yaml --set setup.force=true &&
  kubectl -n mcp-tunnel rollout status deployment/mcp-tunnel &&
  kubectl -n mcp-tunnel get pods -l app.kubernetes.io/component=gateway
```